"Beyond Standard Prompting" is the appendix of the Bedrock Edition of Anthropic's Prompt Engineering Interactive Tutorial, in the anthropics/courses GitHub repository. It comes after the nine chapters and holds methods that the README calls even more advanced. The appendix has four topics, listed in this order: chaining prompts, tool use, empirical performance evaluations, and search & retrieval.